**Streaming an agent's messages as it works**

To start an agent and receive its messages one at a time while the task is in progress, a Claude Agent SDK program iterates over an async iterator. TypeScript does this with `for await`, while Python uses `async for`. The function that hands back this iterator and sets up the agentic loop behind it is `query`, the SDK's main entry point.

```typescript
import { query } from "@anthropic-ai/claude-agent-sdk";

for await (const message of query({
  prompt: "Review utils.py for bugs that would cause crashes. Fix any issues you find.",
  options: { allowedTools: ["Read", "Glob"], permissionMode: "acceptEdits" }
})) {
  console.log(message);
}
```